The review-reputation skill in Anthropic's Small Business plugin reads Shopify order patterns as a form of customer sentiment. Its churn-signals.md reference states that "Behavior leads reviews by weeks," meaning that changes in orders show up before customers write about them. The skill holds that reading this behavior early is the only chance to fix something before it becomes public.